The `ClaudeLanguageModel` initializer in Claude for Foundation Models, the beta Swift package for Apple's Foundation Models framework, takes `name` and `auth` and accepts three more parameters: `baseURL`, `timeout`, and `serverTools`. The default for `baseURL` is `https://api.anthropic.com`, and `serverTools` is for server-side tools. A call with just the first two, where `auth` holds the credential, looks like this:

```swift
ClaudeLanguageModel(name: .opus5_5, auth: auth)
```